A hung command may have spawned child processes, and a failing one may print its error halfway through normal output. A Python shell session for the Claude API bash tool can prepare for each case when it calls `subprocess.Popen`. To let a timeout kill all the children, the shell needs its own process group, which comes from `start_new_session=True`. To keep errors at the point where they occurred, stderr has to flow into the same stream as stdout, which comes from `stderr=subprocess.STDOUT`. Anthropic's example session sets both options but leaves the timeout itself for you to add.